**I'm new to support writing. Who am I supposed to picture reading a help article, and how do I make sure they find it?**

The /kb-article skill, in the customer-support plugin of Anthropic's knowledge-work-plugins repository, answers both in its best practices for knowledge base (KB) writing. Picture the customer who is frustrated and searching for an answer, and be clear, direct and helpful for that person.

On discovery, the skill says every article should be findable through search using the words a customer would type. Its keyword guidance gives an example: write "can't log in" rather than the internal term "authentication failure". It also suggests including exact error messages, because customers copy-paste error text into search.